**Swapping a system prompt or tool list mid-conversation on a thread**

An agent that needs different tools partway through cannot change them on a message thread (Claude API beta for server-held conversations) that has already produced a response. The SDK helper blocks turns with a changed `system` or `tools`, and changes to fields that the thread holds fixed are turned down by the API. The edit belongs on a fresh thread. One option is a copy that you update before it sends anything: in Python, `thread.fork()` followed by `update(...)` on the copy. The other is creating a helper from `thread.params`, which holds the fields and the conversation.